The team behind a concert-ticket exchange bot, which runs on Claude, has worked through a short list: it measured the noise in its scores, confirmed that the refund tool appears in the agent's tool list, recomputed the headline number by hand and spot-checked grades. The lead proposes marking the test review as finished.

Those items come from Step 0.5 of the `/claude-api hillclimb` flow, the checks that must pass before round 1 of running an eval, changing the app and re-running. Each is there because the failure that it guards against has silently wrecked a run.

They are only a subset of the full eval audit checklist, which covers the cases, the runner and the grader. Passing them does not replace that audit. If the bot's eval was built outside `/claude-api build-eval`, the full audit still has to be run.